**I'm new to Claude Managed Agents and I learn much better by stepping through cells than by running a whole app. Is there a notebook that teaches what the road trip planner shows?**

Two notebooks in the anthropics/claude-cookbooks repository cover part of the same ground: `CMA_coordinate_specialist_team.ipynb` and `CMA_watch_subagents_live.ipynb`. CMA stands for Claude Managed Agents. These notebooks cover the same `multiagent` and `event_deltas` features as the road trip planner, in notebook form. They stayed in claude-cookbooks, which keeps the notebook demos, when the planner moved to anthropics/claude-quickstarts because it is a runnable app.